A price sheet showing $0.25 per million tokens for a prompt cache read, $12.50 for a 5-minute cache write and $20 for a 1-hour cache write describes Claude Fable 5.1 at launch. The same launch pricing charged $10 USD for a million input tokens and $50 USD for a million output tokens. These figures belong to that model version, and cache read prices differ from one Claude model to another.